To connect a Claude Code plugin to a Model Context Protocol (MCP) server that uses OAuth, the plugin author writes no authentication configuration at all, since Claude Code runs the OAuth flow. Two fields are enough, `type` and `url`, as in this entry with a placeholder address:

```json
{"service": {"type": "sse", "url": "https://mcp.example.com/sse"}}
```

This minimal entry is the OAuth configuration example in the authentication reference of the mcp-integration skill, part of the plugin-dev toolkit.